**Is there anything in the Claude marketplace for running Bing Ads accounts?**

Yes. Microsoft Ads Skills by PaidSync.ai is a plugin listed in the Claude marketplace for Microsoft Advertising, the platform also known as Bing Ads. Its skills cover six kinds of work: auditing an account, reviewing search terms and negatives, checking the UET tag and conversion goals, checking an import from Google Ads, building a Search campaign, and writing a recap of results. UET is the tag that Microsoft Advertising conversion tracking depends on, so that check belongs to the tracking side of the plugin. The marketplace listing has an "Add to Claude" button for installing it.